Picture a key that carries only `read:compliance_user_data` being used to call `GET /v1/compliance/activities` on the Claude Compliance API. The call is refused with a 403 that asks for `read:compliance_activities` or `read:org_audit`. Adding a scope to the existing key is not possible, so the way to gain it is to create a new key that includes it. The rule behind this is that a Compliance Access Key's scopes are immutable after creation.